An IT administrator at a logistics firm finds an identifier starting with `mcpsrv_` in a support ticket and wants to know which remote MCP server it refers to, without asking around the office. The firm runs Claude Enterprise.

The Get Connector endpoint of the Claude API answers this. `GET /v1/organizations/connectors/{connector_id}` retrieves one of the organization's Connectors by its ID, where a Connector is a remote MCP server that the organization has added. The response includes the Connector's `name` and `url`.

The endpoint belongs to the Connectors API, which is in beta and open to Claude Enterprise organizations only; Claude Platform (Claude Console) organizations and organizations with HIPAA readiness enabled cannot use it. The administrator authenticates with an accepted credential, such as an Admin API key with the `read:connectors` scope, and sends the header `anthropic-beta: ce-connectors-2026-09-16`, since a request without it returns `404`.